**Accepting only the plugin list that was tested**

A software vendor publishes its plugin list as a JSON file on a public website. Gabriel, who manages desktops for a veterinary group, tested today's version and wants exactly that version installed automatically for everyone.

The `manifestSha256` field covers this in Claude Desktop on 3P (third-party deployment). It belongs to `allowedPluginMarketplaces` entries (since 1.17377.1) whose `source` is `url`, and it holds the SHA-256 of the `marketplace.json` to accept. Any other file is refused. Public hosts need the field for plugins to install automatically.

```json
{
  "source": "url",
  "url": "https://vendor.example.com/marketplace.json",
  "manifestSha256": "<SHA-256 of the tested marketplace.json>",
  "installationPreference": "auto_install"
}
```

If the vendor edits the file, the new version no longer matches and is refused until Gabriel sets the new hash.